A high school chemistry teacher is building a semester of lab worksheets with Claude in one long conversation when a message appears saying that Claude is "organizing its thoughts." She wonders whether something has gone wrong and whether she should start over. The message is a sign that automatic context management is working. For users with code execution enabled, Claude watches how close a chat is to its context window limit, meaning the most information it can work with in a single conversation, and summarizes earlier messages as that limit approaches. The notice shows up only occasionally, during long conversations. Her full chat history is preserved, so she can continue with the next worksheet. If her usage limit is running low, though, a new conversation is the better choice, because chats long enough to trigger summarization consume more of it.